Every morning, Dario types the current sprint goals at the top of his first message to Claude Code, and he has a sticky note reminding him to warn teammates about a fragile build script. He already uses hooks, the commands Claude Code runs on events, and wonders whether their JSON output can carry this for him.

Two July 2025 releases added what he needs. Version 1.0.59 (July 23, 2025) let the UserPromptSubmit hook return `additionalContext` in advanced JSON output, which suits the sprint goals. That release also exposed PermissionDecision to hooks, including the "ask" value. Version 1.0.64 (July 30, 2025) added a `systemMessage` field to hook JSON output for displaying warnings and context, which suits the build-script warning.

To use both `additionalContext` and `systemMessage`, Dario needs Claude Code 1.0.64 or later.